Because deletion of a Claude Platform API key cannot be reversed, a replaced legacy workspace key is switched off in two stages with a test between them. The first stage is **Disable**; you then verify that Claude API requests go through on the new key; the second stage is **Delete**. Both controls are on the Claude Console's API keys page at `platform.claude.com/keys/api-keys`. Should the test fail, **Re-enable** restores a disabled key, though not while the **Allow creating new API keys** setting is off.